**How recent is Claude Opus 5's knowledge? I see two different "cutoff" terms and can't tell which matters.**

For Claude Opus 5 (`claude-opus-5`), both terms point to the same month: May 2026. The reliable knowledge cutoff is the date through which the model's knowledge is most extensive and reliable, and it is May 2026. The training data cutoff is listed separately and is May 2026 too. Don't confuse either with the release date, which was July 24, 2026. If you need a more recent cutoff within the Opus family, Claude Opus 5.6 has a reliable knowledge cutoff of Oct 2026.